**Q: Everyone says the bigger Claude model at low effort ends up cheapest. My job sends large documents in, gets one short reply back, and scores the same at any effort. Same story for me?**

Probably not. Your workload is input-heavy, single-shot and effort-flat, which is the exception class in a model × effort cost search. For these jobs, per-token price dominates what you pay.

You still run the staircase walk, the search that steps down a model tier on a pass and up an effort notch on a fail, and you still enter at the highest cost-plausible new-generation tier at low effort. Expect it to descend through the tiers quickly, and budget your repeat runs for the bottom rows of the grid. Your own eval gives the final answer.